An open-source mapping library already has a folder of agent instructions for tasks like regenerating tile fixtures. The maintainer is now building an issue-triage bot and wonders where those files must sit for the bot to pick them up.

Claude Managed Agents can take skills from a GitHub repository. The location is specific: a `.claude/skills` directory at the root of the repository.

```
mapping-library/
  .claude/
    skills/
  src/
```

Timing is specific as well. A session, which is one run that references a stored agent, discovers the skills when it starts. The maintainer moves the instruction folder to the root-level `.claude/skills` path, attaches the repository to the bot's sessions as a resource, and merges skill changes before starting the session that should find them.